Marta runs operations for an in-house legal department, and her general counsel wants a monthly report. It should cover two things: what the rest of the business has asked the lawyers to do, and what the company's contract data shows. Marta usually assembles both parts by hand.

Her department works in SpotDraft, so the SpotDraft plugin listed in the Claude marketplace applies to both halves of the job. With the plugin, Claude can query legal intake requests and tasks, which supplies the material for the first half. Claude can also run analytics queries against the user's contract data for reporting, which supplies the second. After connecting Claude to SpotDraft, Marta asks it about the department's intake requests and tasks, and then asks for an analytics query on the contract data that her report needs.